A teacher who has already specified the scope of a request may never be asked about particular students, since the R8 (scope/defaults) question that comes before generation does not fire. If that teacher has also said nothing about learner needs, Claude's first reply is supposed to disclose the fallback it used: Universal Design for Learning (UDL) defaults, meaning sentence supports and vocabulary in every tier. The same addition invites ELL levels, IEP goals or specific student data so that the materials can be adjusted. This instruction appears in Anthropic's k12-lesson-differentiation skill.